**Q: Our Claude Enterprise org accepted Anthropic's BAA. Now the team wants connectors, the "Ask Your Org" search, the Chrome tool and skills. Where do those stand?**

Three of the four involve third-party data flows, and Anthropic's Business Associate Agreement (BAA) doesn't cover those flows. That applies to MCPs and Connectors, to Enterprise Search (the feature called "Ask Your Org"), and to Claude in Chrome. Skills are available in Claude Enterprise, but they are not covered under the BAA either. Don't confuse Enterprise Search with Web search or Research, which are core chat features of Claude Enterprise and are eligible under the BAA.